Self-hosted Claude Managed Agents is the option that places the whole Managed Agents service on your own infrastructure. You take on hosting for four components: the API, the agent loop, the storage and the sandboxes. It should not be confused with self-hosted sandboxes, which have a much smaller scope. Those sandboxes only execute the agent's tool calls on your infrastructure, with Claude still running on Anthropic's side.